Payment trouble, missing permission and an oversized request each get their own status code on the Claude API. When the problem lies with billing or payment, expect 402 `billing_error`. If the credential you authenticated with is not allowed to do what the request asks, the answer is 403 `permission_error`. A request that goes over the size limits is rejected with 413 `request_too_large`. Resending is not the remedy in any of these cases, because none of them is retryable.